**Q: Some values in my Claude Code plugin's settings file contain colons, spaces and regex symbols. Is there anything I need to watch for when my bash script uses them?**

Always quote the shell variable when you use it. That rule comes from the parsing guide in plugin-dev's plugin-settings skill (anthropics/claude-plugins-official), which warns that values with special characters in `.claude/plugin-name.local.md` need careful handling. Its examples are a message with a colon, a path with spaces and a regular expression:

```yaml
message: "Error: Something went wrong!"
path: "/path/with spaces/file.txt"
regex: "^[a-zA-Z0-9_]+$"
```

The guide's safe parsing removes the surrounding double quotes from the YAML value, then keeps the variable inside quotes when printing it:

```bash
FRONTMATTER=$(sed -n '/^---$/,/^---$/{ /^---$/d; p; }' "$FILE")
MESSAGE=$(echo "$FRONTMATTER" | grep '^message:' | sed 's/message: *//' | sed 's/^"\(.*\)"$/\1/')

echo "Message: $MESSAGE"  # Quoted!
```